**Claude Sonnet 5.5 to Claude Opus 5.5, and back**

Claude Sonnet 5.5 hands its reasoning up to Claude Opus 5.5 but cannot take reasoning back. The upward move keeps the `thinking` blocks: when it was observed on the Claude API on 2026-10-14, `input_transformations` came back as `[]`, meaning nothing was dropped. In the other direction, Claude Sonnet 5.5 does not read blocks from Claude Opus 5.5. It also cannot read those of Claude Opus 5 or of any Claude Fable or Claude Mythos model.